# Refactoring log: paths removed from and added to our fallback credit client

Our client retries refused Claude requests on another model with fallback credit, a beta feature that credits the cost of caching the conversation again. This cleanup aligned the code with how redemption behaves.

**Deleted: the `continuation_excluded` handler.** The API never returns this reason. A continued response (a retry that appends the refused `content`) for a request that can't be continued is a 400 error in both redemption modes, `strict` and `best_effort`.

**Added: 400 handling under `best_effort`.** The old code assumed that this mode always serves the retry. Besides the case above, a continued response with a failing token gets a 400 on models that reject prefill. `strict` returns a 400 for it as well.

**Deleted: redemption through a continue request.** Tokens from message threads are single-use, and continuing the thread can't redeem them. The retry now creates a thread or uses none, and sends the full conversation with the `system` and `tools` in effect. After a timeout the client treats the token as possibly spent, because such failures can consume it silently.

**Split: one beta exemption list became per-platform.** On the Claude API, `fast-mode-2026-02-01` needn't match between the refused request and the retry, while on Claude Models on Google Cloud (Google managed) the retry must omit it. `thinking-binding-controls-2026-08-01` is exempt too, but has to match on Google Cloud (Google managed) and Amazon Bedrock.

**Fixed: outcome logging.** With `fallback-credit-2026-07-01`, a stream delivers `usage.fallback_credit` in `message_start` and once more in the final `message_delta`. We were logging these as two results and copying them to sibling retries. The client now stores one outcome per response, since the object describes that response alone.